The constructor call `new ContentBlockParam(b.Json)` turns a block from a Claude API response into a block that can be sent in a request, in Anthropic's C# SDK. Applied with LINQ's `Select` to every block in a response's `Content` and collected with `ToList()`, it produces the `Content` of an `AssistantMessageParam`. That message records the earlier reply as an assistant turn. The code needs `using System.Linq;`.

```csharp
// first is the result of client.Messages.Create; messages is a List<MessageParam>
messages.Add(new AssistantMessageParam
{
    Content = first.Content.Select(b => new ContentBlockParam(b.Json)).ToList(),
});
```